# Questions Ruby developers ask about the Claude Files API

These answers apply to the Anthropic Ruby SDK, version 1.64.0 or later, where the Files API is reached through `client.files`.

**Our code still sets `files-api-2025-04-14`. Is that header needed?**
It is not. That value comes from the beta period. The Files API is out of beta, so older code should move to `client.files`, which takes no beta header once the SDK is at 1.64.0 or newer.

**After uploading, what do I put in the Messages API request?**
Use the ID of the upload. `client.files.upload` returns an object, and its `id` goes into a content block's source under the key `file_id`.

**I uploaded a screenshot, not a PDF. What changes?**
Only the block's `type` changes, from `"document"` to `"image"`. The source keeps its shape:

```ruby
{ type: "image", source: { type: "file", file_id: file.id } }
```

**Claude generated a file. How do I get it onto disk?**
Download it by ID, read the result, and write it out in binary mode:

```ruby
path = "output/result.bin"
File.binwrite(path, client.files.download(file_id).read)
```

Here `file_id` holds the ID of the generated file.

**Can I save it under the name the file already has?**
Pick the destination yourself, as the snippet does with `path`, and do not use the file's own name.

**How do I go through all of my files when the list spans several pages?**
Call `client.files.list` and iterate with `auto_paging_each`, which carries the iteration across pages of results.